**A relative path that still works on the third command**

`cat test.txt` names no directory, so it succeeds only if the shell is where the file was written. When Claude's bash tool requests `cd /tmp`, then `echo 'Hello' > test.txt`, then the `cat`, the file turns up because the location set by the first command still holds. Environment variables survive between commands in the same manner. What provides this is a persistent bash session, one process that the application keeps alive across tool calls on the Claude API. In Python, the sequence reads:

```python
commands = ["cd /tmp", "echo 'Hello' > test.txt", "cat test.txt"]
```